Lucía's company runs a long-lived agent with many callback registrations on an MCP server. She wants to renew them rarely, asks for a long lifetime, and is surprised to be given a shorter one.

This is the expected negotiation in the MCP Events Extension (SEP-3415, created 2026-10-05, status Final). The client suggests the webhook TTL, the subscription's time to live, with `ttlMs`, and the server's grant is authoritative. Lucía's agent should schedule refreshes from the granted value.

The grant SHOULD only shorten the suggestion. This "less than or equal" rule keeps the server from delivering past the client's expected lifetime. One exception exists: a server may clamp a suggestion up to its own minimum, a floor that protects it from refresh storms. SIP `Expires` and WebSub `lease_seconds` are precedents.